Adversarial verification of findings by scripted multi-agent jobs depends on the Claude Code build: it is what happens when the build includes the Workflow tool, while an older build automatically uses plain subagents instead. Five steps of Anthropic's Code Modernization plugin run this way, namely `uplift`, `reimagine`, `assess --portfolio`, `harden` and `extract-rules`.